Anthropic's verifier service account is the identity that a Google Cloud project grants a role to when you link it in Claude Platform's Verification Portal, and the command you run names it. A domain-restricted sharing policy, which limits IAM grants to your organization's members, can block that grant. The command then fails with “do not belong to a permitted customer” or “not in permitted organization”. Ask your Google Cloud organization admins to permit the grant for this project, and run the command again afterward.